**Switching Claude's output style from the CLI**

Changing Claude's role, tone, or output format from the Claude Code CLI means activating an output style, which is a saved instruction set stored as a markdown file. One way is to pick the style after running `/config`. The other is to name it directly in a command, provided Claude Code is at v2.1.269 or later. That command is `/output-style <style>`, so `/output-style concise` activates the style called `concise`.